An employee on Claude Enterprise who goes looking for Cowork and can't find it hasn't lost anything: Cowork now sits inside each conversation. Nobody has to announce "this is a task" either. Claude judges for itself whether to reply briefly or take on larger work, and short questions are still answered quickly. This behavior is unified Claude, the combined chat and Cowork experience. Organizations with customer-managed encryption keys, the HIPAA-ready configuration, or zero data retention for Claude Code can't get it yet.